**`is_error` results versus `invalid_request_error` (browser use tool)**

`is_error: true` and `invalid_request_error` belong to different layers of the Claude API's browser use tool (`browser_toolset_20260801`). The first is a flag that your executor, the application code that runs browser actions, puts on a `tool_result` when an action fails. Claude receives that result as input it can read and adapt to. The second is the API's rejection of a malformed request. It comes back to your application before Claude runs, so Claude never gets a chance to work around it.